**Add a Telemetry Destination Workspace: repeated calls**

The Claude API's Add a Telemetry Destination Workspace endpoint, `POST /v1/organizations/telemetry_destinations/{destination_id}/workspaces/{workspace_id}`, leaves everything as it was when the workspace is already on the destination's workspace list. No second entry is created and the list is not modified. The response in that case is the entry that already exists, a `TelemetryDestinationWorkspace` object for that destination and workspace.